The three `marketplace_*` events on the Compliance API Activity Feed track plugin marketplaces in a Claude Enterprise organization. `marketplace_created` fires when the first upload creates the library marketplace. `marketplace_updated` has two triggers: a change to a marketplace's default installation setting, or a synchronization started in claude.ai by an administrator or owner. `marketplace_deleted` fires when a marketplace is deleted in claude.ai together with its plugins, and no per-plugin events accompany it.